# A conversation about message threads and async tools on the Claude Messages API

Two engineers whose organization has Legacy ZDR (legacy zero data retention) discuss adding the `thread` parameter to their `/v1/messages` requests.

**Mara:** A message thread never touches durable storage. Why isn't it ZDR eligible?

**Tobias:** The rating is No for ZDR and No for HIPAA, even though the handling is tight. The conversation, system prompt and tools are held in memory, encrypted under a server-managed key, and deleted no more than 1 hour after the thread's last use.

**Mara:** What would we see if we sent `thread` anyway?

**Tobias:** Under Legacy ZDR, and under EFS ZDR, which is in beta, the API blocks some requests that include it. Those return a `400` with `thread_unsupported_request`. The fix is to send the full conversation without `thread`.

**Mara:** Suppose one service does use threads. Does that change anything for the others?

**Tobias:** No. Using message threads doesn't affect our use of other ZDR-eligible features.

**Mara:** Our agent relies on async tools, meaning the wait tool and tool results marked `status: "running"`. Do pending calls get stored somewhere?

**Tobias:** Without a message thread, async tools add no storage of their own. On a thread, the thread's retention applies to the whole conversation, and that includes calls that are still running.

**Mara:** So for that agent, the thread is what takes the conversation out of ZDR eligibility.

**Tobias:** Yes. We can keep the async tools and send the full conversation with each request.